An infrastructure engineer at a heating-and-cooling field-service company is deciding where one retention setting belongs in the deployment templates: once globally, once per contractor, or somewhere else. The company's repair assistant serves Claude Opus 5.6 to contractors through Amazon Bedrock in several Regions.

The setting is the `aws_review` retention mode. A platform needs it to serve Claude Opus 5.6 or Claude Fable models to end customers who don't use Enterprise Frontier Safeguards (EFS), the feature that keeps retained data in customer-controlled storage. The mode applies to the platform's AWS account, set with `put-account-data-retention`, and each Region gets its own call. With `REGIONS` holding the Regions in use:

```bash
for REGION in $REGIONS; do
  aws bedrock put-account-data-retention --mode aws_review --region "$REGION"
done
```

In the templates it therefore appears once per account and Region pair. The command takes no project, and contractors without EFS don't need one.